**What 720p and 1080p video need in a Zoom Video SDK web app**

Reaching 720p or 1080p with the Zoom Video SDK for Web takes a change on the server as well as code in the browser. The server has to send COOP/COEP headers, and the app can test for HD support with `stream.isSupportHDVideo()`, where `stream` is the session's stream object. According to the Zoom plugin's video-sdk/web skill, the headers matter because HD video depends on a feature that needs them: SharedArrayBuffer.